# Code review: a GitHub Actions script that seeds Claude Code plugins

The step below builds a seed, a plugins directory that Claude Code later loads without cloning. The marketplace is a private repository separate from the workflow's own.

```bash
export GH_TOKEN="$MARKETPLACE_TOKEN"
gh auth setup-git
CLAUDE_CODE_PLUGIN_CACHE_DIR=/opt/claude-seed claude plugin marketplace add your-org/your-marketplace
CLAUDE_CODE_PLUGIN_CACHE_DIR=/opt/claude-seed claude plugin install code-formatter@your-marketplace
```

**Lines 1–2.** The order is right: CI/CD needs a git credential helper before any install from a private repository. Please confirm that `MARKETPLACE_TOKEN` is a personal access token or app token with read access to the marketplace repository. The default workflow token is limited to the workflow's own repository.

**Lines 3–4.** `CLAUDE_CODE_PLUGIN_CACHE_DIR` sends both commands to the seed instead of `~/.claude/plugins`. Expect the same layout: `known_marketplaces.json`, `marketplaces/<name>/` and `cache/<marketplace>/<plugin>/<version>/`. Mounting the directory at another path later is fine.

**Source check.** If user or managed settings declare `your-marketplace` in `extraKnownMarketplaces`, build from exactly that source and `ref`. The marketplace allowlist and blocklist test a seed marketplace's recorded source too, so verify that `your-org/your-marketplace` is allowed.

**Missing: the runtime variable.** The container's environment needs `CLAUDE_CODE_PLUGIN_SEED_DIR=/opt/claude-seed`. Should a second seed be added, separate the paths with `:` on Unix or `;` on Windows, and mind the order, since Claude Code takes a marketplace or plugin cache from the first seed containing it.

**For jobs that install at runtime instead.** A `-p` or CI run installs marketplaces and plugins in the background, which can leave a plugin absent from the first turn. Those jobs should set `CLAUDE_CODE_SYNC_PLUGIN_INSTALL=1` so that the first query waits for the install.